A materials buyer is told a rectangular bracket will be cut from round bar. She asks whether the bar is really big enough once the outer skin is machined off.

The geometry estimate contract in Anthropic's claude-for-manufacturing plugin illustrates the answer with a stock `fit_check` in its worked example (sample data). The cleanup allowance is added to each side of the section, and the resulting diagonal is compared with the bar diameter. A marginal fit is recorded as fitting, with a warning:

```yaml
  fit_check:
    part_envelope: "2.000 x 1.250 in section"
    cleanup_allowance: "0.050 in per side, plant standard (Plant context)"
    fits: true
    flag: "Section with cleanup is 2.100 x 1.350 in, diagonal 2.496 in, against 2.5 in bar: fits with 0.004 in on the diameter. Any bar at the low end of its size tolerance will not clean up."
```

She should read `flag` alongside `fits`, because the flag says which bars will fail.